**Timeline minimap and Threads tab**

The timeline minimap in the Console session viewer for Claude Managed Agents draws one lane per thread when the session is multiagent. Further per-thread detail is in the **Threads** tab of the Inspector side panel, which lists each thread's status, context size and cost. That tab also charts context size for the current thread and lets you switch threads. Access to the viewer is limited to Developers and Admins.